**Is there a Claude plugin for making Instagram feed posts, and what does it include?**

Yes. The Claude marketplace on claude.com lists a plugin called Instagram Posts Skills - Automations.app, which bundles 12 Instagram Posts Agent Skills. According to its listing, the skills cover static feed post briefs, single-image design, carousel storyboards, captions, educational and product posts, offers, social proof, brand voice, accessibility, and approval-ready publishing handoffs. Among the named skills are `instagram-brand-voice-localization`, `instagram-caption-cta`, `instagram-carousel-storyboard`, `instagram-educational-post`, `instagram-feed-accessibility` and `instagram-feed-approval-handoff`. The listing page has an "Add to Claude" button.